**Q: Aptos is Office's default font now, so surely it's the safest thing for Claude to fall back on in a PowerPoint deck?**

The pptx skill in Anthropic's anthropics/skills GitHub repository says the opposite: Claude should never default to Aptos. It is Office's post-2023 default, but the skill finds it unreliable on both ends.

On the checking side, the skill's QA environment, where slides are rendered with LibreOffice for inspection, has no metric-compatible substitute for Aptos. On the viewing side, the font is missing from older Office installs. When the user hasn't specified a font, the skill prefers its safe-list fonts for body text, such as Calibri or Arial.